**`bypassPermissions` and Full Access in the Trajectory Labs test**

Claude Code's `bypassPermissions` mode and Codex's Full Access mode were included in the prompt injection evaluation that Anthropic commissioned from Trajectory Labs, using product versions current on July 17, 2026. Anthropic's latest models averaged a 0.09% attack success rate in `bypassPermissions` without additional safeguards, below the 5.83% recorded for GPT-5.6 Sol in Codex's Auto-review mode. GPT-5.6 Sol in Full Access mode had 19.03%. Rates differed between tasks where tools return text and tasks that require working a browser through screenshots, and OpenAI models showed higher rates on browser tasks.